**Cost, context and intelligence: the three goals of one Code with Claude session**

Spending less, keeping context under control and getting more intelligence were the three aims that Anthropic grouped into a single session at Code with Claude. Live demonstrations were the chosen format, and their stated purpose was to show how the platform's newest capabilities could be applied in practice. The session with this three-part billing was titled "Getting more out of the Claude Platform."